**I do the books for a small team. If I hook Entendre up to Claude, am I limited to looking things up, or can it also record entries?**

It goes beyond lookups. According to Entendre's listing in the Claude marketplace, the reading side covers browsing accounts, querying transactions and reviewing balances. The listing also says you can classify activity, create journal entries, generate reports, and keep your general ledger in sync. Creating journal entries is the part that answers your question directly: recording is among the capabilities the listing claims. Entendre's listing adds that all of this happens without exporting data or switching tools, because Claude is connected to Entendre's Unified API and you work from a single conversation.